# Code review: a Ruby client for Claude Fable 5.2

A pull request adds this call to the Claude API, written with the Anthropic Ruby SDK:

```ruby
message = client.messages.create(
  model: :"claude-fable-5-2",
  max_tokens: 16000,
  messages: [{ role: "user", content: question }],
  betas: ["server-side-fallback-2026-07-01"]
)
puts "refused" if message.stop_reason == "refusal"
```

**Comment 1: wrong method for `betas:`.** That argument is valid only on methods under `client.beta`. `client.messages.create` is the non-beta path, so the call has to move to `client.beta.messages.create`.

**Comment 2: the fallback itself is missing.** A refusal fallback names another model to take over a request that was refused. The feature is opt-in, and a refused request with no fallback simply stops. New code for `claude-fable-5-2` should send the server-side `fallbacks` parameter by default, together with the beta header `server-side-fallback-2026-07-01`.

**Comment 3: string versus symbol.** The refusal stop reason is the symbol `:refusal`. When it is set, the response also carries structured `stop_details` with a `category` and an `explanation`, which say more than the word "refused".

The revised version addresses all three comments:

```ruby
message = client.beta.messages.create(
  model: :"claude-fable-5-2",
  max_tokens: 16000,
  fallbacks: [{model: "claude-opus-4-8"}],
  messages: [{ role: "user", content: question }],
  betas: ["server-side-fallback-2026-07-01"]
)

if message.stop_reason == :refusal && message.stop_details
  puts "Category: #{message.stop_details.category}"
  puts "Explanation: #{message.stop_details.explanation}"
end
```

This form applies where the provider supports server-side fallbacks.